**Agents, environments, vaults, and skills as code**

An engineer who works with Claude Managed Agents can manage agents, environments, vaults, and skills as code, taking each change through review, plan, and apply steps. These four are the examples of Claude Managed Agents resources that Anthropic listed in the Claude changelog on Dec 3, 2026. The tool that covers them is the Anthropic Terraform provider, which was in beta as of that entry.